A home-appliance troubleshooting bot runs on Claude Haiku 4.5. Its developer wants the reasoning from the first diagnostic turn to remain available when the customer replies three messages later, and is checking whether that happens unprompted.

By default it doesn't on this model. When a Claude API request omits the `clear_thinking_20251015` strategy, thinking is kept only for the turn in progress on Claude Opus 4.1 and earlier, Claude Sonnet 4.5 and earlier, and Claude Haiku 4.5 and earlier. Claude Haiku 5.5 and later behave differently and keep all prior thinking.

The way to change this is thinking block clearing, the context editing strategy named `clear_thinking_20251015`, which controls `thinking` blocks from earlier assistant turns. The developer sends the beta header `context-management-2025-06-27`, includes the strategy, and sets `keep` to preserve more thinking. Context editing is in beta and supports `claude-haiku-4-5-20251001`.